Kenji prepares grant reports for a conservation charity. One large AI request that reads field notes, summarizes them and formats the report makes too many mistakes, and he doesn't mind waiting longer for a better result.

His situation matches the advice on sequential workflows in Anthropic's "Building Effective AI Agents" guide. A sequential workflow passes work along a predetermined path, and the guide recommends it when a task can be cleanly decomposed into fixed subtasks. The main goal is to trade off latency for higher accuracy by making each AI call an easier, more focused task. Two conditions come with the advice: the availability and performance characteristics of every agent in the pipeline should be understood, and failures or delays in one agent's processing should be tolerable for overall task completion. If both hold, Kenji can split reading, summarizing and formatting into separate calls.